**`async_tools` and the session budget are fixed at creation**

`async_tools` is the Claude Managed Agents (beta) setting that lets an agent continue working while tool calls are open, and its value can't be changed once the session exists. A session budget, which limits the session's cost, can't be added afterward either. The two are linked because async tools can add runtime and token costs. A budget intended to contain those costs belongs in the same create request that enables the feature. Its amount is expressed in cents, so "500" means $5.